A podcast editor would like the sound of an interview both as one mix and sorted by person, and her engineer, Tomás, needs to know where the unprocessed audio comes in. With the Zoom Video SDK for Linux, raw audio arrives through three callbacks of `IZoomVideoSDKDelegate`, the C++ interface for session events. The API reference in the partner-built Zoom plugin (anthropics/knowledge-work-plugins) declares them this way:

```cpp
virtual void onMixedAudioRawDataReceived(AudioRawData* data_) = 0;
virtual void onOneWayAudioRawDataReceived(AudioRawData* data_,
                                         IZoomVideoSDKUser* pUser) = 0;
virtual void onSharedAudioRawDataReceived(AudioRawData* data_) = 0;
```

Each one passes an `AudioRawData*`, the SDK's handler for PCM audio, whose `GetBuffer()` returns a PCM 16-bit buffer. Only `onOneWayAudioRawDataReceived` also passes an `IZoomVideoSDKUser*`. That makes it the one Tomás uses to sort audio by person, since the mixed and shared callbacks carry the audio data and no user.